**Q: My understanding is that the ASC 845 swap skill in the TRES Finance plugin won't write new values to my ledger until I say yes. Is that right?**

That is correct. The `tres-asc845-swap-reprice-skill` in the TRES Finance plugin for Claude Code gives Claude this instruction in bold: "Never run mutations without explicit user confirmation." Mutations here are the GraphQL calls that change data in TRES Finance. Claude first shows a preview of the reprice plan. Only after you confirm does it execute `setManualFiatValue` for each inflow subtransaction, meaning each leg of a swap where an asset was received. The variables for those calls come from `reprice_mutations.json`, a file that the skill's orchestrator script, `orchestrate_reprice.py`, writes along with the plan.